Threshold compaction (beta) in Python comes down to one call and one append per turn. The call enables automatic summarization of older context on Claude Opus 5.6 through the Claude Messages API, and the append stores the reply so that any `compaction` block, which holds the summary, stays in the history.

```python
client = anthropic.Anthropic()

messages = [{"role": "user", "content": "Help me build a website"}]

response = client.beta.messages.create(
    betas=["compact-2026-01-12"],
    model="claude-opus-5-6",
    max_tokens=16000,
    messages=messages,
    context_management={"edits": [{"type": "compact_20260112"}]},
)

messages.append({"role": "assistant", "content": response.content})
```